**Q: My cURL upload to `POST /v1/organizations/plugins` uses `-F 'files=@SKILL.md'` and the file seems to be ignored. What's wrong?**

The part name is missing its brackets. Create Plugin, in the Claude Plugins API for Claude Enterprise organizations, reads only file parts named `files[]`; a part called plain `files` is not read. The cURL pattern is:

```bash
-F 'files[]=@SKILL.md;filename=skills/review-pr/SKILL.md'
```

Here `@SKILL.md` is the local file being sent, and `filename=` gives its path within the Plugin. Repeat the `-F` option once per file, always with the name `files[]`, and make sure one of the parts is the manifest, `.claude-plugin/plugin.json`, which every upload has to include.